**Keeping analytics-only details out of Claude Code's requests to Anthropic**

Tool run times and other analytics-only details can be omitted from what Claude Code sends to Anthropic's API. Version 2.1.359 (January 5, 2027) introduced this behavior and tied it to three variables, of which only one has to be set. They are `DO_NOT_TRACK`, `CLAUDE_CODE_DISABLE_NONESSENTIAL_TRAFFIC` and `DISABLE_TELEMETRY`.